**Some of our Slack channels have guests in them. Does Anthropic's Terraform provider have a setting for what Claude Tag does then?**

Yes, the `anthropic_beta_claude_tag_slack_channel` resource has `settings.guest_policy`, which sets what Claude does in a channel while a Slack guest is in it. It is a nested attribute with three options: `allow`, `channel_only` and `restrict`. Null clears it, and the policy is then inherited.

Take care when clearing it, including by leaving it out of `settings`. Clearing a `guest_policy` of `restrict` can let Claude answer in the channel while a Slack guest is present. The API can also refuse to clear `guest_policy`, in which case the apply fails and changes nothing, and you should add the stored value to `settings`.